A technical writer is putting together an onboarding wiki for a team that builds on Zoom, and she wants to link only to the primary documentation for the JavaScript package the team uses, `@zoom/rivet`. The Rivet Reference Map, a reference file of the rivet-sdk skill in the partner-built Zoom plugin in anthropics/knowledge-work-plugins, names three canonical sources of Rivet documentation.

The product docs are at https://developers.zoom.us/docs/rivet/. The JavaScript docs sit one level below, at https://developers.zoom.us/docs/rivet/javascript/. The TypeDoc reference is on a different host, at https://zoom.github.io/rivet-javascript/modules.html, and the map takes its list of seven Rivet modules from the TypeDoc module index. Her wiki needs those three links. The map lists sample repositories separately, as links for validation.